**Q: Once the report is written, does the initiating-coverage skill check it against anything?**

Task 5 (Report Assembly) ends with a final verification list. The initiating-coverage skill in Anthropic's anthropics/financial-services repository first checks four counts in the DOCX report: 30-50 pages, 10,000-15,000 words, 25-35 embedded charts and 12-20 tables. Two further items concern accuracy and sourcing. All citations must be clickable hyperlinks, and the numbers must match the financial model, the Excel workbook from Task 2, exactly. The repository's README adds that its agents draft analyst work product for review by a qualified professional and that you are responsible for verifying outputs.